**Do I have to restart a background job if the conversation gets compacted while it's going?**

Worried Claude "forgets" the call.

**Answer:** No restart is needed. With async tools and threshold compaction (`compact_20260112`) on the Claude Messages API, a call whose latest result before the `compaction` block has `status: "running"` accepts its later results as usual. It makes no difference whether the block holds a summary or has `null` content. The condition is that you keep the messages from before the block; otherwise, a request with a later result of the call returns a 400 error.

For budgeting, a token count includes any call that Claude still receives after a compaction summary, as well as the text that the API adds to results.